A junior leasing agent has two competing offers for the same suite, a list of unfinished to-dos and a tenant to look up. His team keeps all of it in Yardi Deal Manager, and he asks a colleague whether the Claude add-on goes beyond deals and reports. It does. The Yardi Deal Manager plugin, which connects that data to Claude for conversational questions, lists five more tools on its Claude marketplace page:

```
dm_proposals_get_proposals
dm_proposals_get_proposal_comparison
dm_tenant_get_tenants
dm_pendingtask_get_pending_tasks
dm_object_get_object_detail
```

The first two are the proposal tools, one named for getting proposals and one for a proposal comparison, which is the name closest to his two offers. `dm_tenant_get_tenants` is named for tenants, `dm_pendingtask_get_pending_tasks` for pending tasks and `dm_object_get_object_detail` for object detail.